Before approving a junior programmer's first Windows video calling build, a team lead wants a short checklist of what usually breaks. The Zoom plugin's build errors guide for the Zoom Video SDK for Windows sums up its advice in four steps.

First, include `<windows.h>`, then `<cstdint>`, then the SDK headers, because those headers use `uint32_t` without including `<cstdint>` themselves:

```cpp
#include <windows.h>
#include <cstdint>
#include "zoom_video_sdk_api.h"
```

Second, link `sdk.lib`; leaving it out produces an unresolved external symbol `CreateZoomVideoSDKObj`. Third, copy the DLLs to the output directory, or the program stops because `sdk.dll` was not found. Fourth, implement all 80+ delegate methods, meaning the callbacks declared in `IZoomVideoSDKDelegate`. They are pure virtual, so even unused ones need an empty implementation such as `void onSessionLeave() override {}`. A missing one triggers error C2259, "cannot instantiate abstract class".